`RequestTurnoffAllAICompanions()` and `RequestTurnOnAllAICompanions()` are methods of `IMeetingAICompanionController` in the Zoom Meeting SDK for Windows. They are for non-host users, who call them to ask the host to toggle all AI Companion features. The partner-built Zoom plugin in Anthropic's knowledge-work-plugins repository pairs each with its own check: `CanRequestTurnoffAllAICompanions()` before the off request and `CanRequestTurnOnAllAICompanions()` before the on request.

```cpp
// For non-host users
if (aiCtrl->CanRequestTurnoffAllAICompanions()) {
    aiCtrl->RequestTurnoffAllAICompanions();
}

if (aiCtrl->CanRequestTurnOnAllAICompanions()) {
    aiCtrl->RequestTurnOnAllAICompanions();
}
```